A Pro, Max, or Ultra subscriber who wants a copy of their Claude Duet chats, working notes, and scheduled tasks can get them by running a Claude data export, though their files will not come along with it. The same tool serves a person who wants to keep saved monthly recaps. Recaps are generally exported, but some exceptions apply, so not every saved recap is guaranteed to appear.